Users of an aircraft-leasing desk's internal assistant have been told to "paste only the pages that matter," because a full lease with its schedules is more text than Claude's context window can take in one Claude API request. The developer wants to stop asking people to choose pages.

The method that fits is meta-summarization, a chunking technique with three steps:

1. Break the document into smaller, manageable chunks.
2. Have Claude summarize each chunk separately.
3. Give Claude the chunk summaries and have it combine them into one summary of the entire document.

Each request then carries either one chunk or the set of chunk summaries, never the whole lease. Legal summarization often meets this problem, with one long document or with many related documents at once. The same three steps apply when a user uploads a lease together with its related agreements.